Web, mobile, desktop, or a routine: these four ways of starting a Claude Code session still apply when an organization moves the sessions onto its own compute. What changes is the place of execution, which becomes the organization's network rather than Anthropic's infrastructure. Anthropic offers this arrangement through self-hosted environments, announced in public beta on Aug 6, 2026.